Finding out which usage tier an organization is on, and which Claude API limits currently apply to it, takes a visit to the Claude Console. The place to look is the Rate limits page (`platform.claude.com/spending/rate-limits`). An exception affects organizations on Claude Platform on AWS or on Claude Models on Google Cloud (Anthropic managed): all of them see **Custom tier** on that page, so the label does not reveal their real usage tier.